**Q: We reach Claude through Microsoft Foundry, so I assumed only Microsoft's terms govern our data. Our legal team wants confirmation. Is that right?**

No, both companies' terms are in play. Anthropic's data use terms apply to calls to Claude made through Microsoft Foundry, and Microsoft's terms apply to your use of Foundry as well.

On Anthropic's side, point your legal team to two documents:

- The Commercial Terms of Service: https://www.anthropic.com/legal/commercial-terms
- The Data Processing Addendum: https://www.anthropic.com/legal/data-processing-addendum

One exception changes what they should read. If your company negotiated its own agreement with Anthropic and that agreement covers Foundry, refer to the negotiated agreement instead of those two standard documents.